After finishing the final lesson of the Claude Academy course "Deploying Claude Enterprise with confidence", a learner has two items left. The first is listed at 10 minutes, and the second is a completion badge. That 10-minute item is titled "Course quiz", and no other quiz appears in this course on rolling out Claude Enterprise.